Jonas, a QA engineer, needs a test-gap report in hand before deciding what to ask Claude next. His skill runs in a separate subagent, and in the terminal it heads off to the background.

A Claude Code skill with `context: fork` can be made to wait with one frontmatter line:

```yaml
---
name: test-gaps
description: Report untested modules
context: fork
background: false
---

List modules that have no tests, with file references.
```

With `background: false`, Claude Code waits for the subagent's result. It also waits in cases like these: with the `-p` flag or the Agent SDK; when `CLAUDE_CODE_DISABLE_BACKGROUND_TASKS` is `1`; when an earlier invocation of the same forked skill is still running; and when a session-scoped scheduled task fires with the skill as its prompt. The environment variable also turns off other background task features, so Jonas picks the frontmatter setting.